SDK methods that create Claude Managed Agents (beta) agents, environments and sessions are called `create`, which makes it easy to guess wrong when attaching a `file` or `github_repository` to a session. The right Python and TypeScript method is `client.beta.sessions.resources.add`. It corresponds to `POST /v1/sessions/{session_id}/resources`, the AddResource operation. Two limits apply: sessions in self-hosted environments have these two resource types rejected, and the endpoint does not attach `memory_store` resources, which belong in session creation.